**The Enterprise Frontier Safeguards card in the Verification Portal doesn't offer me the terms. A colleague mentioned Apply and View buttons. What do they mean?**

The label on the **Enterprise Frontier Safeguards** card tells you where your company stands with this beta offering. **Apply** means you need to apply. **View** means your company has already applied.

If you see **View**, look at the application's page. A **Finish setup** button there takes you to the terms. Without that button, you wait for Anthropic's decision.

Should the portal not open, or if none of these cases explains why your Claude Platform on AWS organization lacks access, ask your Anthropic account team or contact Anthropic support.